A music school director surveys her current students, finds that nearly all are happy with the lesson format, and concludes that nothing needs to change. Everyone who quit last year was absent from the survey. The statistical-analysis skill in Anthropic's Data Analyst plugin calls this survivorship bias: you can only analyze entities that "survived" to be in your dataset. It gives two examples. Analyzing active users ignores those who churned, meaning those who left, and analyzing successful companies ignores those that failed. The director's survey resembles the first case, with former students in the place of churned users. The skill tells Claude to always ask one question: "Who is missing from this dataset, and would their inclusion change the conclusion?" For the school, the missing people are the students who left, and their answers might differ from those she collected.